**Which Claude SDK version has `client.organization`?**

*Polyglot shop. Need the versions where the non-beta Admin API methods landed.*

The Claude Admin API methods for areas such as members, invites, workspaces, and API keys left beta in these releases, announced September 30, 2026:

| Client | Version |
|---|---|
| Python SDK | 1.10.0 |
| TypeScript SDK | 0.130.0 |
| C# SDK | 12.52.0 |
| Go SDK | 1.77.0 |
| Java SDK | 2.67.0 |
| PHP SDK | 0.53.0 |
| Ruby SDK | 1.75.0 |
| `ant` CLI | 1.37.0 |

In the SDKs the methods sit under `client.organization`, and in the CLI under `ant organization`. The same versions retain `client.beta.organization` and `ant beta:organization`.